Suppose you ask Claude to add an item to a grocery list and are never asked to approve access. Start by making sure the app involved, here Reminders, is installed on the phone and has been set up. Next, open Settings > Privacy & Security to review the iOS system permissions, and confirm that the permissions Claude needs are turned on. Together these are the troubleshooting steps for missing permission prompts in Claude for iOS.